**Q: I lead a platform team at a large company, and we're assessing the Claude API for a company-wide rollout. I've looked for a "start trial" option and can't find one. How do we arrange an evaluation?**

Contact Anthropic sales at `claude.com/contact-sales` and ask about a trial. That is the route for organizations evaluating the Claude API for enterprise use.

You couldn't find the option because the Claude API has no self-serve trial, meaning one you activate on your own. It also has no free tier, and new accounts include no free credits. If your engineers want to begin another way, they can buy credits on the Billing page of the Claude Console, with a minimum purchase of $5 USD, or claim the monthly API credits included in a Claude Max, Ultra, or Team plan.